Daniel, a contractor, has his own preferences for Claude Code, his client's team has shared conventions, and the client's company has its own policy. He assumes only one set of instructions can be active and has been wondering which one Claude will drop.

Claude drops none of them. CLAUDE.md, the guidance file for Claude Code, is not a single file in the project. It can live in four locations:

- **Managed policy:** the org-level file controlled by the platform team.
- **User:** personal preferences across every project on the machine.
- **Project:** the team's file, checked into the repo.
- **Local:** personal notes for one repository, ignored by git.

Claude loads all four together at launch, and they stack. Daniel can leave each instruction in the location that matches its audience instead of copying everything into one file.